An infrastructure lead has to decide where a new agent will run once it leaves a developer's machine. Anthropic's article "Don't let infrastructure slow down your agent build" answers with an agent runtime, which lets a team pin the harness, package it in a container, and set a network policy with resource limits. Both the evaluation agent and the production agent should run there. The network policy needs attention: in most enterprises it sends the runtime's outbound traffic through the company's egress proxy, and that proxy has to allow each host the agent calls. For teams that don't want to build a runtime themselves, the article names Claude Managed Agents as one option.